More tokens do not always buy better results from Claude. A Claude Sonnet 5.6 user who finds `medium` insufficient should try `high` and `xhigh` next, since the level above them can burn many more tokens without improving anything. Claude Fable 5.2 and Claude Mythos 5.2 show a similar pattern: going past `xhigh` adds time and cost, often for just a small gain, and suits only ceiling measurements or rare tasks where time and tokens are no concern. The level behind both cautions is `max` effort.